Priya runs operations for a small online shop, and her team keeps its monitoring in Grafana. She would like to work with those dashboards and alerts from inside Claude instead of switching between windows all day, and she wonders whether a ready-made connection exists.

One does. The Grafana MCP Server is a plugin listed in the Claude marketplace on claude.com. Its listing describes it as "An MCP server giving access to Grafana dashboards, datasources, alerting, and more", which covers the dashboards and alerts that Priya cares about as well as the datasources.

To get it, she opens the listing at https://claude.com/marketplace/plugins/grafana-mcp-server and chooses "Add to Claude", a link that opens in a new tab. The same page names the plugin's tools, such as `get_dashboard_by_uid` and `alerting_manage_rules`.